In Claude Managed Agents (beta), an outcome tells a session two things: what the end result should look like and how its quality is measured. Given that target, the agent works toward it, self-evaluating and revising until the outcome is met or the allowed iterations run out. It fits tasks where you can describe the finished state, such as a spreadsheet with specific sheets and assumptions, and want the agent to iterate by itself.